Claude Opus 5 is an Anthropic model that was released on July 24, 2026 and is called on the Claude API with the model ID `claude-opus-5`. Its lifecycle status is Active (legacy). It remains available, but it is no longer the current Opus model. That position belongs to Claude Opus 5.6, and developers who use `claude-opus-5` should consider migrating to it.